A cost analyst at a travel company wants to know what a cloud-savings integration for Claude offers apart from building purchase plans. She is looking for ways to see existing deals, browse what can be bought and examine spending.

The Archera connector in the Claude marketplace links Claude to a company's cloud commitments on AWS, Azure and Google Cloud. Besides its commitment plan tools, it lists seven tools named for commitments:

```
commitments
commitments_metrics
commitments_summary
commitment_attributes
commitment_comparison
commitment_details
commitment_types
```

Three more are named for the catalog of purchasable SKUs:

```
catalog_sku_attributes
catalog_sku_details
catalog_sku_offer_comparison
```

The remaining two are `apply_exchange_recommendations` and `cost_explorer`. Archera says the connector lets users inspect individual commitments, compare offers for a given SKU and quantity, model exchanges, and explore total cloud spend over any range, all in plain language.